"How Anthropic enables self-service data analytics with Claude", an Anthropic article from June 3, 2026, names two traditional routes to self-service analytics and the drawbacks of each. The first makes the data model more accessible to less technical coworkers through wide, denormalized tables; as the business scales, this often produces overlapping views with inconsistent definitions, and it does little for employees with little desire to learn SQL. The second creates more ringfenced environments for users, which often misses the long tail of business questions and leads to metric and dashboard bloat as teams silo their work.